**When Claude Sonnet 5 and Claude Sonnet 5.5 show different costs in Anthropic's optimization benchmarks, is that down to different input and output prices?**

No, for the runs where Anthropic states the rates. In the "Optimizing for cost and intelligence" guide, Claude Sonnet 5 figures use $2 USD per million input tokens and $10 USD per million output tokens, and the Claude Sonnet 5.5 figures from the September 24, 2026, runs use those same two prices. A cost gap between those figures therefore has to come from something other than the input and output rates. Cache reads are priced separately: the September 24 runs used Claude Sonnet 5.5's current cache-read price of $0.10 USD per million tokens.